Lazy consensus is the default first step for decisions in a Model Context Protocol (MCP) Working Group under SEP-2149 (Final, created 2025-01-15). A proposal is announced with a clear deadline: 5 days minimum for minor items and 10 days for significant items. Silence is consent, so the proposal is accepted if no block is raised by the deadline. Any WG Member, the group's tier for sustained contributors, may block with a documented objection. A block must propose alternatives or clear criteria for resolution.